Camille, who maintains an API and its client library, let two Claude Code sessions work out an interface change by replying to each other. After many rounds the conversation went quiet. She considered closing both terminals and explaining everything again.

That isn't needed. With cross-session messaging, where Claude sends text from one Claude Code session to another using the `SendMessage` tool, a long exchange can pause or stop after many replies. Messaging itself is still on, which Camille confirms when `/list-agents` works normally.

To resume the exchange, type a prompt in the sending session. Camille goes to the terminal whose reply never arrived on the other side and types, "Continue the discussion with the client library session." One sign of a pause is a `SendMessage` result that begins `Not delivered: this session keeps answering other sessions`.